The Otto Travel plugin for Claude remembers how a user travels, according to its marketplace listing. A user tells Otto their seat, cabin, airline or hotel brand once, and Otto saves those choices for future searches. The plugin's list of tools, the named operations it offers, includes two that refer to preferences: `read_preferences` and `write_preference`.